**Q: My paging code for `client.beta.files.list()` uses `has_more` and `after_id=`. It broke on upgrade. What's the replacement?**

Version 1.2.0 (2026-08-27) of the Anthropic Python SDK changed the page type. The method began returning `SyncPageCursor[BetaFileMetadata]` or `AsyncPageCursor[BetaFileMetadata]`, which carry `data` and `next_page`, and it began paginating with `page=` and `ids=`. These replaced `SyncPage` and `AsyncPage` with their `data`, `has_more`, `first_id` and `last_id` fields and the `before_id=` and `after_id=` arguments.

Iterating the result for auto-pagination was unchanged, so a loop like this one, where `client` is your synchronous SDK client, needs no edits:

```python
for file in client.beta.files.list():
    print(file)
```